**`email` versus `email_address` in Compliance API records**

`email` and `user_id` sit at the top level of a group member record in the Claude Compliance API. User preference records (from the beta, Claude Enterprise-only endpoint) use a different shape, with `id` and `email_address` nested in a `user` object.

```json
{"user_id": "user_01WxYzAbCdEfGhJkMnPqRsTu", "email": "priya@example.com"}
```

```json
{"user": {"id": "user_01WxYzAbCdEfGhJkMnPqRsTu", "email_address": "priya@example.com"}}
```

Both snippets are trimmed to the identity fields. For a group member's full name, look the person up in the organization users list.